**Q: Getting a 400 when I edit a federation issuer we archived. What now?**

Create a new issuer. In the Claude API, a federation issuer (an external OIDC identity provider registered with your organization) cannot be updated once it has been archived. Calling Update Federation Issuer, `POST /v1/organizations/federation_issuers/{federation_issuer_id}`, on an archived issuer returns HTTP 400, so adjusting the request body won't help. The remedy is to register a new federation issuer with the settings you wanted. The `FederationIssuer` object includes the fields `archived_at` and `archived_by_actor_id`, which record the archiving.